A catering company runs a menu-suggestion agent that event planners use and a back-office agent that places supplier orders. The developer put their secrets in two differently named stores and assumed the names kept them apart.

With Claude Managed Agents (beta), the dividing line for vaults is the workspace. Anyone able to start sessions in a workspace can reference that workspace's vaults, so workloads with different trust levels belong in separate workspaces. The developer moves the ordering agent's vault to its own workspace, then confines each application to a single one. The preferred way is a Workload Identity Federation rule enabled only in that workspace; it gives the application short-lived Claude API access tokens, which leaves no long-lived Claude API key to leak. Where that is not possible, an API key scoped to the one workspace is the alternative.